Nadia is writing a desktop app that connects to many third-party Model Context Protocol (MCP) servers. She cannot know in advance which protocol edition each one speaks, and she wonders how the two sides agree without an opening handshake.

Under SEP-2575, an MCP proposal created on 2025-06-18, negotiation happens inline:

1. Her client sends a request with its preferred version in the `MCP-Protocol-Version` header and the `io.modelcontextprotocol/protocolVersion` field of `_meta`.
2. A server that supports that version processes the request normally.
3. Otherwise it returns an `UnsupportedProtocolVersionError` containing its `supported` list.
4. The client picks a version both sides support and retries.

Nadia adds a handler that compares `supported` with her app's own versions and resends the request. SEP-2575 has Final status and does not reflect later changes, so she follows the current MCP specification for authoritative rules.